Before scheduling a periodic cleanup of a freight-tracking agent's notes, a backend developer wants to validate the model name at startup instead of accepting any string from an environment variable.

The cleanup uses Dreams in Claude Managed Agents (research preview on the Claude API, access by request), where Claude rebuilds a memory store, the agent's saved notes, using past session transcripts. The `model` passed when creating a dream is the model that runs the dreaming pipeline, and only select models are supported. The allowlist is:

- `claude-fable-5-2`, `claude-fable-5-1`, `claude-fable-5`
- `claude-opus-5-6`, `claude-opus-5-5`, `claude-opus-5`, `claude-opus-4-8`, `claude-opus-4-7`
- `claude-sonnet-5-6`, `claude-sonnet-5-5`, `claude-sonnet-5`, `claude-sonnet-4-6`
- `claude-haiku-5-5`

The startup check can compare the configured value against these thirteen IDs and refuse anything else, since a model outside the list is not supported for dreams.